If a research assistant's footnotes have to hold up when someone follows them, two things matter: each one must lead to a real place in the supplied documents, and it should lead to the best supporting quote. Prompt instructions alone do worse on the second point, according to Anthropic's evaluations, which found a built-in alternative significantly more likely to select the most relevant quotes. That alternative also guarantees valid pointers, because the Claude API itself parses the references and extracts the quoted text into `cited_text`. It is the citations feature.